**Locking a role out of session writes**

Orchard-mapping runs at a drone-survey firm are agent sessions, some in a self-hosted environment. One was interrupted midway by a utility role, so the developer copies the lockdown used for agents: deny create, update and archive.

That list is one short on Claude Platform on AWS. Agents can only be archived, whereas sessions can be archived or deleted. Blocking every write route under `/v1/sessions` means denying four IAM actions in the `aws-external-anthropic` namespace:

```text
CreateSession    POST /v1/sessions
UpdateSession    POST /v1/sessions/{id}, plus event, resource and thread writes
ArchiveSession   POST /v1/sessions/{id}/archive
DeleteSession    DELETE /v1/sessions/{id}
```

One path remains open afterwards. A principal holding `ProcessEnvironmentWork`, the action for self-hosted environment workers, can still stop a session running in a self-hosted environment. That action should be granted only to principals that run such workers.